# Design note: retry rules for an EFS provisioning script

A provisioning script creates workspaces through the Claude Admin API with an Amazon S3 bucket attached, then sends test traffic through the Messages API. The bucket is customer-owned storage under Enterprise Frontier Safeguards (EFS, beta): it sits in our cloud account and holds Sealed Safety Data. Errors here call for different responses, so the script branches on the error code.

**Wait, then resend.** A Create Workspace request that returns `authorization_check_unavailable` created nothing. The script reads `Retry-After`, sleeps that many seconds and sends the request again. On Claude Platform, a Messages API request may also get a 503 with code `storage_not_ready` while the bucket change takes effect. The script tries again a minute later. For a workspace with no earlier bucket, the change usually lands within 10 minutes, though it can run longer.

**Change the request.** `human_review_on_with_external_storage` and `transcripts_storage_required` also leave no workspace behind. The first needs `human_review` set to type `disabled`, and the second needs `transcripts_storage` added.

**Stop and hand over to a person.** No workspace is created in these cases either:

- `approval_required`: the organization lacks Anthropic's approval to turn off Anthropic Human Review.
- `baa_confirmation_required`: the organization has a Business Associate Agreement (BAA), so someone turns on EFS in the Claude Console and selects the protected health information checkbox.
- `grant_required`: approval covered only specific workspaces, and a new one isn't among them. Organizations on Legacy Zero Data Retention (ZDR) contact the Anthropic account team. Others create the workspace without a bucket, have it approved through that team, then attach.

**Do not resend.** With `workspace_created_incomplete`, the workspace has been created, so the script must not repeat the request.